**I've got a working `client.messages.create` call in Python against claude-opus-5-6. What's the smallest change that switches on file-based memory?**

Add one entry to `tools`. The memory tool lets Claude keep files that persist across conversations, and you declare it like this:

```python
import anthropic

client = anthropic.Anthropic()

message = client.messages.create(
    model="claude-opus-5-6",
    max_tokens=2048,
    messages=[{"role": "user", "content": "Pick up the migration plan where we left off."}],
    tools=[{"type": "memory_20250818", "name": "memory"}],
)
```

Those two keys are the complete configuration. Keep `name` as exactly `memory`, and skip the input schema, since Anthropic provides this tool. It is available on all Claude 4 and later models. The entry only declares the tool, though: your application still needs a client-side handler that runs the memory commands Claude requests and rejects paths outside `/memories`.